**Was your Google Cloud organization created on or after May 3, 2024?**

If so, its default is to permit IAM grants only to the organization's members. That default can interrupt the setup of a Google Cloud bucket for Enterprise Frontier Safeguards (beta) customer-owned storage, where a Terraform file must grant access to Anthropic. Unless you have allowed the required accounts, the Terraform apply ends early with an error along the lines of "One or more users named in the policy do not belong to a permitted customer." The setting responsible is called domain-restricted sharing, and it only blocks the apply when it is on.